**Decision guide: who to contact about Claude Models on Google Cloud (Anthropic managed)**

Claude Models on Google Cloud (Anthropic managed) is the Claude API, run by Anthropic and reached through your Google Cloud project. Two companies are involved in every deployment, and support is divided between them. Google Cloud Support covers your account, access, and billing. Anthropic Support covers Claude itself.

Start by naming the subject of your problem, then pick the matching destination.

| Subject of the problem | Where to go |
|---|---|
| Your Google Cloud account | Google Cloud Support |
| Access | Google Cloud Support |
| A billing question | Google Cloud Support |
| Claude models | Anthropic Support |
| API errors | Anthropic Support |
| Rate limits | Anthropic Support |
| Managing the subscription and billing yourself | Google Cloud Marketplace |

Google Cloud Support is at https://cloud.google.com/support. Instructions for reaching Anthropic Support are at https://support.claude.com/en/articles/9015913-how-to-get-support.

The last row of the table is a console and not a support team. You buy Claude Models on Google Cloud (Anthropic managed) through a Marketplace listing, and Google Cloud Marketplace at https://console.cloud.google.com/marketplace is where you manage that subscription and its billing afterward. A billing question that needs help from support belongs with Google Cloud Support.

Rate limits are the easiest row to misplace. Requests go through your Google Cloud project and Google Cloud bills for them, so Google Cloud can look like the owner of the limits. On this offering, rate limits count as part of Claude itself, and Anthropic Support handles them.